**Q: What does Westlaw Deep Research actually search, and what do I get back?**

According to the `cocounsel-legal:deep-research` skill in the CoCounsel Legal plugin, Westlaw Deep Research searches Westlaw's database of caselaw, statutes, and administrative decisions. What comes back is a written research report that explains, analyzes, or synthesizes the relevant authority. The skill describes the method as "an agentic process that mirrors the methodology of human researchers," one that uses Westlaw's proprietary tools to systematically analyze the content available on Westlaw and Practical Law. That characterization is the skill's own description of the product.